# A Session in Sequence: What Claude Code 2.1.251 Changed at Each Stage

**Installation.** The native binary in Claude Code 2.1.251 is about 5 MB smaller. The changelog has a separate entry for the removal of syntax highlighting for six rarely used languages (1c, gml, isbl, mathematica, maxima, sqf), and it credits that removal with a binary 2.5 MB smaller.

**Start or resume.** On a resume, `SessionStart` hooks are given the session's staleness and an estimate of the re-cache cost.

**Setting effort.** A default level chosen with `/effort` is saved for the model in use. Every model holds on to its own setting across switches.

**Switching models.** Two hook events added in this release cover the switch: `PreModelSwitch` and `PostModelSwitch`. Hooks can use them to block, confirm, or annotate the change of model.

**Checking the cache.** The `/cost` output includes a prompt-cache line for the session, with hit ratio, misses, tokens re-cached, and warm/cold state. A `prompt_cache` object carries matching data to status line scripts.

**Reading the footer.** On Bedrock, Vertex, and Foundry, and when telemetry is off, the PR badge no longer depends on `gh pr view`. It calls the GitHub API directly via `gh auth token`, `GH_TOKEN`, or `GITHUB_TOKEN`.

**Running `/radio`.** The command works on Bedrock, Vertex AI, Foundry, and Claude Platform on AWS, and with telemetry disabled.

**Continuing on the web.** In VS Code, `/remote-control` toggles Remote Control. A footer pill took the place of the banner, appears while Remote Control is on or has failed, and opens the session on claude.ai/code.